**`/effort` and `ultrathink` on Bedrock, Google Cloud and the Claude apps gateway**

`/effort` and `ultrathink` were both improved in Claude Code 2.1.347 for sessions on Bedrock, Google Cloud and the Claude apps gateway. The improvements apply with newer models. Changing the effort level keeps the prompt cache, and `ultrathink` runs its turn at the xhigh effort level.